An IT coordinator at a design agency is asked two questions by the developers she supports. Which Claude Code version first worked with Anthropic's Sonnet 4.6 model? And which version lets them use, from the coding tool, the connectors available on claude.ai?

Two consecutive releases supply the answers. Claude Code 2.1.45 added support for Claude Sonnet 4.6. The next one, Claude Code 2.1.46, added support for using claude.ai MCP connectors in Claude Code.

So a developer on 2.1.45 has Sonnet 4.6 support but is one version short of the claude.ai MCP connector support, which arrived in 2.1.46. The coordinator can compare each developer's version number against 2.1.45 for the model and 2.1.46 for the connectors.